**Not approved** is a status on the Claude Console's OAuth apps page (https://platform.claude.com/customers/oauth-apps) for Linked billing apps, which are in beta. It means that Anthropic has reviewed either the app or a change to it and didn't approve it. Its counterpart, **In review**, also covers both cases and means that the review is still under way. An app that you haven't published shows **Testing**.